**Being asked before a project's dev server starts**

On macOS and Linux, a Code session under an organization's configuration asks before it launches a project's dev server, even in a permission mode such as Bypass or Auto. Windows was brought into line on 2026-11-10, in a change for third-party (3P) deployments that came with Claude Desktop v5.1231.0 and covered those two modes.